Charts in an equity research report should show the same numbers as the financial model and valuation they are drawn from. To hold to that, a chart set is checked for five things: a match with the model and valuation data, correct units and labels ($ millions, percentages and so on), a suitable scale and range, the same time periods across charts, and verified calculations. This list is the data-accuracy standard of Task 4, the chart-generation step of Anthropic's initiating-coverage skill in `anthropics/financial-services`.